Lena, a mobile developer, added `anthropic.claude-haiku-4-5` to the model list in her Claude Code settings file. The new entry appeared in the `/model` picker, but the plain `haiku` option that she used before vanished.

This is how the `availableModels` setting merges entries. The ID she added belongs to Mantle, the Amazon Bedrock endpoint that serves Claude through the native Anthropic API shape. That ID and the bare `haiku` alias resolve to the same model family, so Claude Code keeps only the more specific of the two.

The fix is to also list version prefixes or full IDs for the versions that should stay selectable:

```json
{
  "availableModels": ["opus", "sonnet", "claude-haiku-4-5", "anthropic.claude-haiku-4-5"]
}
```

Anyone copying this example should swap `anthropic.claude-haiku-4-5` for a Mantle ID that their account has been granted. The picker offers only what the list contains.